**Q: If I edit a generated file in anthropic-sdk-typescript, the next regeneration just wipes my change out, doesn't it?**

It doesn't. The CLAUDE.md in anthropics/anthropic-sdk-typescript says new generator output is merged with hand edits, so an edit to a generated file survives regeneration, though it can conflict with it.

What matters is where the lines go, not how many there are. Changing lines the generator writes, such as a method's parameters or how it builds the request, is likely to conflict the next time the spec changes. Adding lines of your own, such as a new file, a new method, or a block in a method body, is usually fine, even a large one. When resolving a conflict with a codegen push, don't bring back code the generator removed.